A language-practice app greets learners with "Bonjour, ready to chat?" and stores that greeting as the first item of the conversation it sends to Claude. The request returns a 400. While debugging, the developer retypes the model name by hand and starts getting a 404 instead.

These are two separate mistakes. In a Claude API request the first message must have role `user`, and a history that opens with an `assistant` message returns a 400. A typo in the model ID returns a 404, which a valid ID such as `claude-opus-5-6` fixes. Neither error is retryable, so the request itself has to change:

```json
{
  "model": "claude-opus-5-6",
  "max_tokens": 400,
  "messages": [{"role": "user", "content": "Let's practice ordering coffee in French."}]
}
```